Irrigation valves on a vineyard are opened by commands that `claude-opus-5-6` streams through the Claude API. The developer's first draft treated a closed command block as permission to act, and she wonders whether that signal is enough when the tools have `strict: true`, the flag that makes inputs follow a JSON Schema.

It isn't enough. Two conditions must both hold before any tool call from a streamed response is executed: the stream ended with a `message_stop` event, and the stop reason is `tool_use`. After any other stop reason, such as `max_tokens` or `schema_enforcement_failed`, or after an `error` event, the last call might be incomplete. Even a `tool_use` block that received its `content_block_stop` is unsafe to run in those cases. Her fix is to queue the valve commands as they arrive, wait for the stream to end, check both conditions, and only then open anything.